The total input formula for a Claude API request adds three fields:

```text
total_input_tokens = cache_read_input_tokens + cache_creation_input_tokens + input_tokens
```

The first term is tokens read from the prompt cache, the second is tokens written to it, and the third covers just what comes after the last cache breakpoint. A 50-token user question about a 200k-token cached document totals 200,050 tokens, although the response shows `input_tokens: 50`.